**`contradicted_by` on Class 6 records in data-consolidate**

Class 6 is the mismatch class for one-sided records in the `data-consolidate` skill of Claude for Manufacturing. Before assigning it, the skill checks whether another data source records the very activity whose absence made the record one-sided, such as an NCR (nonconformance report), inspection rows or a lot citing a production work order with no output. Where one does, the record stays Class 6, carries `contradicted_by` naming that source and record, and is treated as an exception by every consumer. Downtime or maintenance on a machine with no production does not contradict anything.